**Q: How long is too long for the main instructions file of an Agent Skill, and where does the overflow go?**

Keep the body of `SKILL.md` under 500 lines for optimal performance. Once Claude loads that file, each of its tokens competes with conversation history and other context.

Move anything beyond that into separate files using progressive disclosure, which means Claude loads extra material only when a task needs it. A BigQuery Skill, for example, can keep `SKILL.md` as an overview that points to `reference/finance.md`, `reference/sales.md` and `reference/product.md`. For a revenue question, Claude reads just the finance file. The other two stay on the filesystem and consume no context tokens until they are read.